**Q: How does `crm-autopilot` avoid creating duplicate HubSpot contacts?**

It relies on the email address. In the `crm-autopilot` skill, part of Anthropic's Small Business plugin, the HubSpot contact property `email` is the primary identifier for both lookup and deduplication. When the skill searches for a contact, it uses `email` as the search key with a case-insensitive exact match. Capitalization is ignored, so the same address in upper or lower case finds the same record, but the address must otherwise match exactly. Whenever the skill creates a contact, `email` is always set on it.